The Finance Toolkit plugin in the Claude marketplace lists 24 tools. In the order shown on its listing, they are `efficiency`, `liquidity`, `profitability`, `solvency`, `valuation`, `breadth`, `momentum`, `overlap`, `volatility`, `models`, `performance`, `risk`, `options`, `government`, `macroeconomics`, `environment`, `jobs`, `rates`, `fixed_income`, `discovery`, `market_data`, `search_categories`, `search_by_category` and `search_metrics`. The plugin gives AI assistants access to 200+ financial metrics, according to the listing.